**Q: We're split across three ticket and project trackers. Which ones can @claude reach through claude-tag-plugins, and what does each plugin handle?**

The `anthropics/claude-tag-plugins` repository has project-tracking plugins for Asana, Jira and Linear.

- `asana` covers tasks, projects, sections and comments, with list, search and create/update operations.
- `jira` covers searching with JQL, creating and transitioning issues, comments and sprints.
- `linear` covers issues, projects, cycles and teams.

Because each tracker is its own plugin for @claude (Claude Tag), you install only the ones you use. After adding the marketplace with `claude plugin marketplace add anthropics/claude-tag-plugins`, the Jira plugin installs with `claude plugin install jira@claude-tag-plugins`.